The Zoom plugin's Meeting SDK Linux runbook, in Anthropic's knowledge-work-plugins repository, ends its fast decision tree with a branch about events: "Random event behavior -> listeners attached multiple times or detached too early." When events in a Meeting SDK integration on Linux act unpredictably, the runbook therefore points to how listeners are managed, either registered more than once or removed sooner than they should be.